`app/api/session/[id]/route.ts` holds two exercises in Anthropic's Deal Desk workshop on Claude Managed Agents. TODO 4 calls `client.beta.sessions.retrieve(id)`, which the right rail polls for a session's status, agent config, tools and outcome evaluations; after TODO 3 is finished, a participant can watch a messaged session flip to `running` there. TODO 7 calls `client.beta.sessions.delete(id)`, which the Delete button uses after a confirm step.

```ts
client.beta.sessions.retrieve(id)  // TODO 4
client.beta.sessions.delete(id)    // TODO 7
```